**Reference Notes: Common Findings in Four Launch Review Categories**

Several categories of the Eight-Category Launch Review Framework list the problems that commonly turn up in them. The framework belongs to the launch-review skill of the Product Counsel plugin (product-legal) in Anthropic's claude-for-legal repository. Four of those lists follow.

**Contractual commitments**, which concern conflicts with customer-facing promises:
- A new feature contradicts a restriction in the Terms of Service.
- A new dependency carries implications for a service level agreement (SLA).
- A feature that was marketed as "included" moves to a paid tier.

**IP**, which concerns third-party code, content and potentially infringing output:
- A new dependency comes under a copyleft license.
- The provenance of training data is unclear.
- User-generated content has no notice-and-takedown process, in which case the applicable safe-harbor regime is to be researched.

**Regulatory / sector-specific**, which concerns regulated sectors, audiences and jurisdictions:
- The product expands into a regulated sector without the supporting infrastructure the regime requires, namely contracts, controls and disclosures.
- A regulated audience, for example children, could use the feature, and the protections the applicable regime requires are missing.
- The product expands internationally into a jurisdiction that imposes localization, licensing or notice requirements.

**AI governance**, which applies to any use of AI in a launch:
- The use case does not appear in the AI registry.
- A vendor's AI terms permit training on inputs.
- Decisions are automated without a human-in-the-loop design where one may be required.